A template bug at a car-wash franchise's head office produces a one-line network file holding only the build server's range. The sync job is about to send that file as the full set of networks permitted to reach Claude, and the developer has added no checks of his own.

The IP allowlist Admin API (beta) would not catch this kind of mistake. On `POST /v1/organizations/ip_allowlist`, its only safety check is that the new list keeps the address the request is sent from, and it makes that check only while the allowlist is on. The build server's range passes, and every omitted range is removed, which can block users and other systems. Undoing the damage may be incomplete, since a removed range that is over the allowlist limits can't be added back. The job should compare its proposed `ip_ranges` with a fresh read and stop on unexpected removals.